**Q: custCreate vs ssoCreate for Zoom users?**

Both are values of the `action` field sent to `POST /users` when creating a Zoom user, and the user-and-meeting creation guide in the Zoom plugin for Claude (anthropics/knowledge-work-plugins) separates them by how activation happens and where each one fits.

`custCreate` creates a user without email. Activation is manual, and the guide lists custom workflows as its best use.

`ssoCreate` creates an SSO (single sign-on) user. That user is activated by SSO login, and the guide lists enterprise SSO as its best use.

The guide's other two actions are `create`, which activates through an emailed link, and `autoCreate`, which activates immediately.